# Reference card: Claude API parameter validation, version by version

Some 400 `invalid_request_error` responses from the Claude API come from parameter validation. Several of the rules depend on the API version that the request uses. The table compares two versions.

| Request content | Version `2023-06-01` | Version `2026-10-21` |
| --- | --- | --- |
| `temperature` | Must be 0.0-1.0; an invalid value is a 400 | Any value is a 400, on every model |
| `top_p` or `top_k` | See the model note below | Any value is a 400, on every model |

**Model note.** Staying on the older version does not bring the sampling parameters back everywhere. Claude Opus 5.6, Claude Sonnet 5.6, Claude Opus 5.5, Claude Opus 5, Fable 5/5.1/5.2, Opus 4.8 and Opus 4.7 answer 400 when a request sends `temperature`, `top_p` or `top_k`. Claude Sonnet 5.6 can accept a default value before version `2026-10-21`.

**Content blocks on `2026-10-21`.** A content block is one typed piece of a message. Two pairings of block and role are refused with a 400:

- role `assistant` with a `document` block placed directly in the message;
- role `user` with a `text` block whose `citations` is non-empty.

**Checks with no version condition.** A `max_tokens` value that exceeds the limit of the requested model returns a 400. So does a tool definition with an invalid schema.

A 400 is not retryable, so the request itself has to change before it is sent again.